A sales manager types the shop's hourly figure during setup and has two questions: will he get a chance to spot a slip, and could the number end up in a customer's quote? Two rules in the Claude for Manufacturing config profile answer him. The echo rule shows a rate back once, in the onboarding step 10 approval draft, so the plant can catch a typo. After that the rate is confirmed by name, not value, and is used and shown only where the audience rule allows.

The audience rule permits rates in internal artifacts: cost-basis sheets, internal margin lines and priced downtime. It bars them from any customer-facing artifact, the readable setup summary, the config profile page, the gaps list, sample data and logs.